**We've installed the egress gateway for self-hosted Claude Managed Agents on Kubernetes, and now every single request from the sandboxes returns 503. It isn't one host, it's everything. Where should we look?**

Look at your cluster's networking. The likely cause is that it rewrites the pods' addresses on the way to the gateway. The `--masquerade-all` option of kube-proxy is one thing that does this.

The gateway, a proxy between sandboxes and the internet, identifies which sandbox a request came from by the address of its pod. Those addresses therefore have to arrive unmodified. A host missing from your allowed list shows up differently, as a `403` error, so a `503` on all requests points toward address rewriting.